# Administrator Q&A: managing smart reports on Claude Enterprise

Smart reports analyze a team's use of Claude from a sample of its transcripts. These answers cover roles, scope, and the monthly limit.

**Do I have to be an Owner to decide what a report covers?**
No. Primary Owners, Owners, and Admins can all choose the scope, and so can a person with a custom role that has analytics view access.

**How far back can a report look?**
The time range extends up to the last 28 days.

**Can one report cover more than one product?**
Yes. You pick one or more of chat, Claude Code, Claude Cowork, and the unified chat and Cowork experience.

**What else goes into the scope?**
Along with the time range and products, you choose a team and the focus areas for the analysis. You can also add custom questions that Claude answers as it analyzes the transcripts.

**Who can remove a report?**
Admins can delete any smart report.

**We used up this month's reports. When can we create another?**
Once the organization reaches its monthly limit, new reports can't be created until the limit resets. The reset falls on the first day of the next calendar month, and the date is shown on the smart reports page.

**What if we can't wait for the reset?**
Contact your account team if the organization needs more reports before that date.